**What arrives first on an MCP subscription**

After a client opens a notification stream with `subscriptions/listen` under Model Context Protocol (MCP) version 2026-07-28, the order of messages begins in a fixed way. No change notification for that subscription, such as `notifications/tools/list_changed`, can come ahead of the server's acknowledgment. The earliest message to show the subscription's ID, stored in `_meta` as `io.modelcontextprotocol/subscriptionId`, is that acknowledgment. Its method name is `notifications/subscriptions/acknowledged`.